Every enriched row spends credits, so a business owner gets one clear question before any are spent. Under the lead-triage skill in Anthropic's small-business plugin, Claude is told to state how many leads lack a company, ask a single time, and proceed with Apollo or Clay enrichment only if the owner says yes for that run. If the owner declines, or no lead-data connector is connected, those leads fall to an ordering based on HubSpot fields such as `hs_lead_status` and `hs_is_unworked`, which the skill calls the flat-score ladder.